**Why does a "user" message contain our repo's instructions? Nobody typed that**

*Reading a Claude Code session via the Compliance API, and a block of project rules is attributed to the developer.*

The `user` role in a local session transcript (a session on the user's machine, Claude Enterprise only) covers more than typed prompts. Project instruction files such as `CLAUDE.md` appear as ordinary user-role content, which fits what you're describing.

Skills can land there as well. Skill content shows up when the client sends it as message content, and the transcript doesn't distinguish it from other user text. So `role: "user"` on its own doesn't prove that a person wrote the words.